**Q: I'm new to competition math and something confuses me. Why would the math-olympiad plugin tell a stuck solver to attempt a bigger problem than the one it was given?**

A: Because the bigger problem can be the easier one. In Anthropic's math-olympiad plugin, the solver heuristics file presents Pólya's "generalize" move under the name inventor's paradox: a more ambitious problem sometimes has more structure, and that structure makes it easier to solve. The file's illustration compares "Prove for all primes" with "prove for all integers". The version about primes might be the harder of the two if the integer case has a clean induction. Note the hedges in that advice, which says this happens sometimes and, in the example, depends on the induction being available.